When authentication times out in a Zoom Meeting SDK for Windows app, the remedy from the Zoom plugin in Anthropic's knowledge-work-plugins repository is to process Windows messages both while waiting for authentication and inside the main event loop. Each message is passed to `TranslateMessage()` and then `DispatchMessage()`. The messages are read by a loop around `PeekMessage()` with the `PM_REMOVE` flag:

```cpp
MSG msg;
while (PeekMessage(&msg, NULL, 0, 0, PM_REMOVE)) {
    TranslateMessage(&msg);
    DispatchMessage(&msg);
}
```